Ad Library by Markifact, a Claude marketplace plugin for searching the Meta Ad Library and other ad libraries, does not require users to link an advertising account, according to its listing. The listing puts it this way: "No ad account connection needed." The plugin's ad-library skill searches public ad libraries through Markifact.